**Getting machine-readable or unstyled output from `mcpdo`**

A person at a terminal running the MCP Inspector's experimental `mcpdo` client sees readable text by default, styled with ANSI codes on a TTY. Either the `--plain` flag or the `NO_COLOR` environment variable removes that styling. A script or an agent is better served by the payload itself, pretty-printed and not wrapped in a `{ result }` envelope. The readable default corresponds to `--format text`, and the payload output is requested with `--format json`:

```bash
mcpdo @my-server tools/list --format json
```